**The anatomy of `matter.md`**

In the commercial-legal plugin (GitHub repository anthropics/claude-for-legal), the matter-workspace skill gives each client matter its own folder, and `matter.md` is the file that describes the matter. It follows a fixed template.

The first element is a work-product header. Its text is taken from the `## Outputs` section of the plugin config and differs by role; the role is set under `## Who's using this` in the practice-level CLAUDE.md, the file that holds the practice profile. A title and four fields follow:

```markdown
# Matter: [Client] — [short description]

**Slug:** [slug]
**Opened:** [YYYY-MM-DD]
**Status:** active
**Confidentiality:** [standard / heightened / clean-team]
```

The slug is the matter's short lowercase, hyphenated name. Six sections make up the body: Parties (client and counterparty), Matter type, Key facts, Matter-specific overrides, Related matters and Notes on confidentiality.

Matter type is chosen from seven options, namely vendor MSA, customer agreement, NDA, SaaS subscription, amendment, renewal or other, and it carries a one-line rationale. Key facts run 2–5 sentences. They say what the matter is about, who the stakeholders are, what is at stake and what makes the matter different from the default playbook, meaning the practice's standard positions.

Matter-specific overrides are defined narrowly. The template describes them as "Any deviation from the practice-level playbook that applies to this matter and only this matter." Its three illustrations concern the LoL (limitation of liability) cap, the tone taken toward the counterparty and the governing law:

```markdown
- [e.g., "LoL cap: client requires 24 months, not house standard 12."]
- [e.g., "Tone: relationship-preserving — counterparty is a strategic partner."]
- [e.g., "Governing law: must be English law, not Delaware."]
```

These lines are sample entries in the template, not settings that the plugin applies.